One process often has to run for several scopes, and it may depend on background material such as a pricing matrix, a playbook or a compliance framework. Skills in a Claude plugin handle both needs. Because skills accept inputs, a team's own skill can be called as `/close-package Europe` or as `/close-package North America`, keeping the process identical while the scope changes. The background material travels with the skill as supporting reference documents, which Claude loads when the work makes them relevant.